**Q: I'm new to Claude Code's agent view. The PR numbers on my rows are different colors, and I figured yellow just means checks are still running. Is that right?**

Only partly, since yellow also covers failed checks. In agent view (`claude agents`, research preview), a GitHub pull request's number is colored by its status:

| Color | Status |
| :- | :- |
| Yellow | Waiting on checks or review, or checks failed |
| Green | Checks passed and no review is blocking |
| Purple | Merged |
| Grey | Draft or closed |

For a task that ends in a pull request, this label is where you check the result. Review and merge the pull request when its number turns green.